A secondhand furniture marketplace uploads sellers' phone photos at full size so that the model can label each item as a chair, table or lamp. Since the move from Claude Opus 4.5 to Claude Opus 5.6, each photo consumes far more tokens, though the upload code is unchanged.

High-resolution image support is automatic on Claude Opus 5.6. Compared with Claude Opus 4.6, 4.5 and 4.1, the limit on the long edge rises from 1,568 to 2,576 pixels, and the limit on visual tokens rises from 1,568 to 4,784. A full-resolution image can use about three times as many tokens as a result.

An application that doesn't need the extra detail should downsample its images before sending them. If smaller photos are enough for category labels, the marketplace can shrink them first and keep full resolution for jobs where fine detail matters.